# Comparing the Zoom WebSocket events that name a participant

The partner-built Zoom plugin in Anthropic's knowledge-work-plugins repository lists nine meeting events in its WebSockets event reference. The samples for five of them describe the meeting itself: `meeting.created`, `meeting.updated`, `meeting.deleted`, `meeting.started` and `meeting.ended`. The remaining four, `meeting.participant_joined`, `meeting.participant_left`, `meeting.sharing_started` and `meeting.sharing_ended`, have samples with a `participant` object nested inside `payload.object`, the event-specific part of the message. That nested object differs from event to event.

| Event | Triggered when | Fields of `participant` in the sample |
|---|---|---|
| `meeting.participant_joined` | a participant joins the meeting | `id`, `user_id`, `user_name`, `email`, `join_time` |
| `meeting.participant_left` | a participant leaves the meeting | `id`, `user_name`, `leave_time`, `leave_reason` |
| `meeting.sharing_started` | screen sharing begins | `id`, `user_name` |
| `meeting.sharing_ended` | screen sharing ends | `id`, `user_name` |

Only `id` and `user_name` appear in all four samples. The join sample is the fullest description of the person and the only one to show `user_id` and `email`. The leave sample shows a `leave_time` where the join sample has `join_time`, and it adds a `leave_reason`:

```json
"participant": {
  "id": "participant123",
  "user_name": "John Doe",
  "leave_time": "2024-01-25T10:45:00Z",
  "leave_reason": "left the meeting"
}
```

The two sharing samples identify the participant identically and differ elsewhere. Beside `participant`, the `meeting.sharing_started` sample alone has a `sharing_details` object:

```json
"sharing_details": {
  "content": "screen",
  "date_time": "2024-01-25T10:15:00Z"
}
```